**Worked example: running two outside groups' scripts on self-hosted agents**

A developer builds a service where Claude Managed Agents run and debug scripts submitted by two unrelated groups. Neither group's code is trusted. Tools execute in self-hosted sandboxes, containers that the developer operates.

*Layout.* The two groups are two trust boundaries. For untrusted code the rule is one workspace plus one environment per boundary, so she creates two of each.

*Keys.* Each environment's `ANTHROPIC_ENVIRONMENT_KEY` goes into a secrets manager, and she prepares to rotate a key whenever it is exposed. Both jobs are hers, and Anthropic cannot fast-revoke a leaked one.

*Isolation.* Anthropic also cannot sandbox tool execution inside her container, verify her image or supply chain, or enforce retention after tool output lands on her servers. She covers those herself.

*Session secret.* She starts a separate sandbox for every session. An in-process worker would read the work item's per-session `secret` automatically, but in this sandbox-per-session pattern she must deliver it. Her launcher sets `ANTHROPIC_WORK_SECRET` in that session's sandbox only. Passing `work_secret=` (Python), `workSecret` (TypeScript) or `WorkSecret` (Go) explicitly would also work. The value stays out of images, shared volumes and logs.

*Reference notes.* Style rules live in a memory store attached as `read_only`, which the Python SDK worker downloads under `/mnt/memory/`. In a test, a `bash` command overwrites one local file. The edit is never uploaded, yet later tool calls in that session read the altered text, and they keep doing so until the store next changes that memory. She can disable `bash` or mount the path read-only. Her agents need `bash` to run scripts, so she picks the read-only mount.